"Subdomain/Login Failures" is one of the problems described in the Virtual Agent troubleshooting guide of the Zoom plugin, a Claude plugin in Anthropic's knowledge-work-plugins repository. Its symptom is a Zoom Virtual Agent login that fails because of a subdomain connection issue. The guide's fix points to Virtual Agent preferences, where both the subdomain allowlist and the environment settings should be verified.